**Q: Can't an MCP tool just declare in its definition that a header parameter is Base64?**

SEP-2243 (the Model Context Protocol proposal on Streamable HTTP headers, created 2026-02-04, now Final) weighed that idea as "implicit encoding," using an annotation such as `"x-mcp-header-encoding": "base64"`, and turned it down.

It offered the simplest wire format, with no markers or extra headers, but it had two problems. A load balancer or proxy would need the tool's schema to know whether a `Mcp-Param-{Name}` value was encoded or literal, which defeats the reason for exposing values in headers. A fixed per-parameter decision also copes poorly when the same parameter sometimes holds plain ASCII and sometimes doesn't. The SEP instead marks each encoded value in place as `=?base64?{value}?=`.